`api.anthropic.com` is the model inference host for Claude Desktop on third-party (3P) when the configured inference provider is the Claude API. Conversation content goes to this host. It also handles three token operations for browser sign-in: exchange, renewal, and revocation. An organization that uses the Claude API provider must allow it on the perimeter firewall, the corporate network boundary that controls what a device can reach. Traffic to it is HTTPS on port 443, and the firewall rule can match on hostname (SNI) without path-level rules.